The state parameter in Zoom OAuth prevents CSRF (cross-site request forgery), as the zoom-oauth skill in the partner-built Zoom plugin (anthropics/knowledge-work-plugins) explains. Using it takes three steps. The app generates a random state value before the redirect, stores that value in the session, and verifies it when the callback arrives. The skill's `concepts/state-parameter.md` page covers the technique.